No upload is necessary when a Claude Managed Agents (beta) agent needs expertise for everyday document work. Anthropic makes pre-built skills, which are reusable filesystem-based resources, available in each workspace from the start, and the creation step used for custom skills is skipped. A slide deck task maps to `pptx`, a spreadsheet to `xlsx`, a Word file to `docx`, and a PDF to `pdf`.